With AWS credentials, an organization's Compliance Settings can be read by signing the request with SigV4 for `aws-external-anthropic` in the chosen region. The session token travels in `x-amz-security-token`, and `anthropic-workspace-id` names the workspace:

```bash
curl https://aws-external-anthropic.$AWS_REGION.api.aws/v1/organizations/compliance_settings \
    -H 'anthropic-version: 2026-10-21' \
    --aws-sigv4 "aws:amz:$AWS_REGION:aws-external-anthropic" \
    --user "$AWS_ACCESS_KEY_ID:$AWS_SECRET_ACCESS_KEY" \
    -H "x-amz-security-token: $AWS_SESSION_TOKEN" \
    -H "anthropic-workspace-id: $ANTHROPIC_AWS_WORKSPACE_ID"
```

This is the form that the beta Get Compliance Settings call takes on Claude Platform on AWS.